Six script tags load Zoom Meeting SDK Web Component View from the CDN, as an alternative to installing it from NPM. Five of them fetch vendor files from `https://source.zoom.us/{VERSION}/lib/vendor/`: `react.min.js`, `react-dom.min.js`, `redux.min.js`, `redux-thunk.min.js` and `lodash.min.js`. The partner-built Zoom plugin for Claude lists them in that order in its Component View skill, and follows them with the embedded meeting script itself, `zoom-meeting-embedded-{VERSION}.min.js`:

```html
<script src="https://source.zoom.us/zoom-meeting-embedded-{VERSION}.min.js"></script>
```